**Q: I'm new to setting up the Claude Office add-in, and I'd like each person to get their own MCP servers and skills. Which part of the install plugin should I look at?**

Look at `/bootstrap`, one of the commands in the Claude for Microsoft 365 Install plugin from the Claude marketplace. That command builds what the plugin calls the bootstrap endpoint. The listing sums up what the endpoint covers in three items: per-user MCP servers, skills, and dynamic config. Allowing or denying add-in features is handled by a separate command, `/access-policies`, which builds the `access_policies` value, so `/bootstrap` is the one that matches what you describe.